A city library's architecture diagram has one box labelled "AWS" for its planned interlibrary-loan agent. The agent will run on Managed Agents, with Python functions that search partner catalogues, and the developer wants an SDK helper to execute them.

That box needs a more exact label, because three AWS offerings appear in the tool runner's availability and they differ. Claude Platform on AWS lists the tool runner for both the Messages API and Managed Agents. Amazon Bedrock and Amazon Bedrock (bedrock-runtime) list it for the Messages API only. All of these entries are in beta and cover all models.

The loan agent therefore fits Claude Platform on AWS. There the Python SDK's session tool runner executes the catalogue functions for the session's custom tool calls, while the session runs the agent loop. The TypeScript and Go SDKs have a session tool runner too.